# Briefing: The outreach-composer Skill

**What it is.** `outreach-composer` is a skill in Anthropic's Small Business plugin, kept in the anthropics/knowledge-work-plugins repository on GitHub. It writes prospect outreach and follow-up sequences meant to read as though the business owner wrote them, not an AI.

**What it does.** The skill learns a voice profile (a saved record of how the owner writes) from the owner's own sent mail, ties every message to something specific about the prospect, builds the follow-up sequence behind the first message, queues every send for approval, and logs each touch to the CRM.

**When it applies.** It is meant for any request where outreach copy to prospects or customers is the deliverable, even a single message. Requests that should trigger it include "write this cold email," "draft a follow-up," "I need a sequence for this list," "nudge the people who didn't reply," and "write it but don't make it sound like a robot." If no mail connector is available, it runs draft-only so the copy can be pasted anywhere.

**Why voice comes first.** The skill reports that the condition owners set most often is some version of "without sounding like a bot." Owners will not send copy that embarrasses them, so a message that reads as generated is worth nothing, however well it is structured. In the skill's words, "Voice fidelity is the product here, not a finishing touch."

**How that standard is enforced.** Step 4 has Claude run every draft against `reference/slop_test.md` before showing anything to the owner. That file catches the patterns that make copy read as machine-written. The skill says the step is not optional, because it separates copy that gets sent from copy the owner rewrites by hand.